**Case study: one new GitHub token, two mounted repositories, one open Claude Managed Agents session**

A team has a running Claude Managed Agents session (beta, PHP SDK 1.0.0+). Its `resources` array was created with two `github_repository` entries and nothing else: the frontend at `/workspace/frontend` and the backend at `/workspace/backend`. Each entry has its own `url` and `authorization_token`, and the team used the same token in both. That token is now being replaced.

Their first idea was `$client->beta->vaults->credentials->update`. That call rotates an MCP OAuth credential in a vault, the credential store passed to the session through `vaultIDs`, and the vault is where the GitHub MCP server's credential lives. A mount's token is a separate field on the resource entry, so it changes through the session resource endpoints: list first to get IDs, then update.

```php
$listed = $client->beta->sessions->resources->list($session->id);
foreach ($listed->data as $entry) {
    $client->beta->sessions->resources->update(
        $entry->id,
        sessionID: $session->id,
        authorizationToken: 'ghp_your_new_github_token',
    );
}
```

Looping over every entry fits this session only because both resources are repositories that share a token. Taking `$listed->data[0]->id` would have covered the first entry alone. A session with files or a `memory_store` resource, which has no ID, needs the repository entries picked out.

Two details of the call mattered. The argument is `authorizationToken` in camelCase, even though session creation spells the key `authorization_token`. The resource ID is positional and comes before `sessionID`, mirroring the credential update, where the credential ID precedes `vaultID`. Only credential creation starts with the named `vaultID`.